An IT manager at a design agency copied the names her developers like into the company's Claude Code model list, then switched on strict matching. She expects every line to count and wonders what the Default option will now choose.

```json
{
  "availableModels": ["claude-sonnet-5", "best", "opusplan", "default"],
  "availableModelsMatch": "exact"
}
```

`availableModels` is the allowlist of selectable models, and `availableModelsMatch` sets how its entries match. With `"exact"`, Claude Code ignores the entries `best`, `opusplan` and `default`, so only `"claude-sonnet-5"` takes effect and she can delete the other three.

The Default option is limited to the listed models whenever the list names at least one model or family, and hers names Sonnet 5. The matching key works only in managed settings and requires Claude Code v2.1.283 or later.